The `configLibrary/` files, where Claude Desktop on third-party (3P) stores API keys saved in its configuration window, behave differently for tools that read them and tools that write them. A tool that reads the key gets the encrypted value. Don't write that value into another device's files, a managed profile, or a bootstrap response. A tool that writes an unencrypted key still works, and the app encrypts that key at the next launch where secure storage is available.